A medical librarian asked to check the background research for a protocol is surprised to find only a short list of trials and a few excerpts from FDA guidance. Where, he wonders, did the full search output go?

It was dropped on purpose. The clinical-trial-protocol-skill in the anthropics/life-sciences repository follows a data minimization strategy in which each step implements aggressive summarization. It keeps the top results, 5-10 at most. It keeps key facts and IDs, such as NCT numbers and endpoint types, along with concise rationales of 2-3 sentences. It discards the raw query results from the MCP server it uses for protocol research, since they are not needed after analysis. It also discards lower-ranked search results and the full FDA guidance text, retaining only excerpts and citations.